# Help-desk answers: signing in and out of Claude Desktop on 3P with Google Cloud's Agent Platform

**How does a user sign out?**
With in-app Google sign-in, where users log in with their Google account inside the app, they sign out from the Google side. The user opens the third-party connections page of their Google Account at https://myaccount.google.com/connections and revokes the app.

**What does the app do next?**
Claude Desktop detects that the token was revoked and shows a **Sign in again** prompt. Clicking the prompt reopens the Google consent flow in the browser.

**Which credentials apply when the administrator has configured none?**
If `inferenceVertexCredentialsFile`, the OAuth client keys, the Workforce Identity keys and `inferenceCredentialHelper` are all unset, Google's client library uses the standard Application Default Credentials search on the device. The order is `~/.config/gcloud/application_default_credentials.json`, then the environment's metadata server.

**And for a Code session over SSH?**
On a Linux or macOS host, a session with `inferenceVertexCredentialsFile` unset relies on the file that `gcloud auth application-default login` leaves on that host. With the key set, the session uses the file at the matching place under the user's home folder there, and it needs a launcher if the local file is outside the home folder.

**Are credentials the only thing an administrator must configure?**
No. `inferenceModels` must also be set, as a list of publisher model IDs such as `claude-sonnet-5`.